**Four steps in a 3D-print shop's preparation job**

Each order at a print-on-demand shop goes through the same routine: open a settings file, change one material name, run a command-line slicer, and save a short report. The owner asks whether every step needs its own integration.

The built-in toolset of Claude Managed Agents (beta) covers all four. `read` opens a file from the sandbox filesystem, the file area that the agent works in. `edit` performs string replacement in a file, which handles the material swap. `bash` runs bash commands in a shell session, so it can launch the slicer. `write` saves the report to the sandbox filesystem.

All four tools are enabled by default once the agent's `tools` array contains this entry:

```json
{ "type": "agent_toolset_20260401" }
```